Data that travels straight from Validity's APIs (application programming interfaces) and appears inside Claude is what the Validity Engage plugin delivers. Its Claude marketplace listing describes the path in two steps: the data is pulled directly from Validity's APIs, and it is surfaced in Claude. When a user retrieves Deliverability or Inbox placement data through this read-only plugin, Validity's own APIs are where that data comes from.